**Design note: dividing administrative work on a legacy seat-based Claude Enterprise plan**

**Context.** The organization has a legacy seat-based Claude Enterprise plan. This note sets out how roles, seats and monitoring are handled.

**Roles.** Claude Enterprise has four roles that set a member's baseline permissions: Primary Owner, Owner, Admin and User. Enterprise plans add custom roles, which are assigned to groups and control feature access one group at a time. We use the four roles for baseline permissions and custom roles wherever feature access should differ between groups.

**Seats.** Legacy seat-based plans have two seat types, and only one includes Claude Code. A Premium seat does; a Standard seat doesn't. Everyone who needs Claude Code is therefore assigned a Premium seat.

**Who handles which seat request.** Claude Code is enabled for users under Organization settings > Members in the admin console. On this plan type, the two kinds of seat request need different roles:

- Changing a member's seat type, such as Standard to Premium, is open to Admins and above. These requests go to Admins.
- Purchasing more seats is limited to Owners and Primary Owners. Admins pass these requests up.

**Retention and monitoring.** Claude Enterprise retains conversations according to the organization's own policy, so that policy is documented before launch. The Compliance API serves two purposes: it exports conversations, and it provides activity logging for security monitoring. Audit Logs sit alongside it for monitoring, and access to both is configured before launch.